# How to write the June 25, 2026 Claude Desktop keys as JSON

Administrators deliver Claude Desktop managed configuration in two forms: flat MDM keys for plist or registry deployment, and nested JSON for local-file or bootstrap remote configuration. This guide builds a JSON file from the additions in v1.15962.0 (2026-06-25), plus one earlier telemetry key.

1. **List the content capture categories.** `otlpContentCapture` has the type `enum[]`, so its JSON form, `otlp.contentCapture`, is an array. The five values are `userPrompts`, `assistantResponses`, `toolDetails`, `toolContent` and `rawApiBodies`.
2. **Set the desktop telemetry export level.** `otlpDesktopLogLevel` shipped a month earlier, in v1.9255.0 (2026-05-26). It sits in the same `otlp` object as `desktopLogLevel` and takes one of `off`, `error`, `warn`, `info` or `debug`.
3. **Decide on bundled skills.** The boolean `disableBundledSkills` disables bundled skills and workflows. In JSON it keeps its name and goes under `workspace`.
4. **Add managed web search.** The `managedMcpServers[].server` enum gained `"websearch"` in this release. Add an entry to `mcp.managedServers` and choose `brave`, `tavily`, `exa` or `custom` as the provider.

```json
{
  "otlp": {
    "contentCapture": ["toolDetails", "toolContent"],
    "desktopLogLevel": "warn"
  },
  "workspace": {
    "disableBundledSkills": true
  },
  "mcp": {
    "managedServers": [
      {
        "name": "Web search",
        "server": "websearch",
        "provider": "tavily",
        "headers": { "<header-name>": "<string>" }
      }
    ]
  }
}
```

The web search entry above has no `customUrl` field, because that field is for `"provider": "custom"` only and this example uses Tavily.